**`user-profiles-` betas and the `programs` field**

Some betas whose names start with `user-profiles-` leave the `programs` field (`Programs` in C# and Go) out of a Claude Platform user profile. That field contains `programs.efs`, the customer's Enterprise Frontier Safeguards (EFS) status. If you expected a status and saw none, retrieve the individual user profile again with no beta of that prefix. This is the first step in finding the cause.